A postdoc converting absorbance readings has written the sample name and well position right next to each reading. He wonders which of his columns should stay there and which need to move.

According to the field classification guide of the instrument-data-to-allotrope skill (Bio-Research plugin, anthropics/knowledge-work-plugins), seven fields in Allotrope Simple Model (ASM) output must be inside `sample document` and not flattened onto the measurement: `sample identifier`, `written name`, `batch identifier`, `sample role type` (standard, blank, control, unknown), `location identifier` (a well position such as A1), `well plate identifier` (the plate barcode) and `description`. Flattening them breaks schema compliance.

In the guide's correct example, `measurement identifier` and the measured `absorbance` remain on the measurement:

```json
{
  "measurement identifier": "TEST_001",
  "sample document": {
    "sample identifier": "Sample_A",
    "location identifier": "A1",
    "well plate identifier": "96WP001"
  },
  "absorbance": {"value": 0.5, "unit": "(unitless)"}
}
```